**Code review: a curl script for the Amazon Bedrock Stream Events endpoint**

A teammate submitted this draft for following the events of a Managed Agents session on Amazon Bedrock through the beta Stream Events endpoint:

```bash
curl https://bedrock.$AWS_REGION.amazonaws.com/anthropic/v1/sessions/$SESSION_ID/events/stream \
    -H 'anthropic-version: 2026-10-21' \
    --user "$AWS_ACCESS_KEY_ID:$AWS_SECRET_ACCESS_KEY"
```

**What is right.** The URL is correct: region in the hostname, session ID in the path. The version header has the value that Anthropic's reference request uses, and the key pair is written properly as access key ID, colon, secret access key.

**Signing is missing.** The reference request authenticates with AWS Signature Version 4. In curl that takes `--aws-sigv4 "aws:amz:$AWS_REGION:bedrock"`, a string that names the region and the `bedrock` service. The draft supplies credentials but never asks curl to sign.

**The session token is missing.** The reference request sends it in its own header, `x-amz-security-token: $AWS_SESSION_TOKEN`.

**The beta header is missing.** The endpoint lists `anthropic-version` and `anthropic-beta` as optional headers, yet the reference request sends both, with `anthropic-beta` set to `managed-agents-2026-04-01`. Matching it is the reviewer's recommendation.

The revised command adds those three lines:

```bash
curl https://bedrock.$AWS_REGION.amazonaws.com/anthropic/v1/sessions/$SESSION_ID/events/stream \
    -H 'anthropic-version: 2026-10-21' \
    -H 'anthropic-beta: managed-agents-2026-04-01' \
    --aws-sigv4 "aws:amz:$AWS_REGION:bedrock" \
    --user "$AWS_ACCESS_KEY_ID:$AWS_SECRET_ACCESS_KEY" \
    -H "x-amz-security-token: $AWS_SESSION_TOKEN"
```